`platform_federation_rule_archived` is an activity type returned by `GET /v1/compliance/activities`, the Claude API endpoint that lists compliance activities. It records that an OIDC federation rule was archived. A federation rule is what allows tokens from a federation issuer to authenticate as a service account, a user or an OAuth app. The activity's `federation_rule_id` field is a string holding the tagged ID of the rule that was archived.